**Code review: workspace membership helpers for the Claude Admin API (Python SDK)**

The pull request adds helpers that manage who belongs to a workspace, using the Admin API, which administers an organization programmatically. Two lines need changes.

```python
WS = "wrkspc_01JwQvzr7rXLA5AGx3HKfFUJ"
USER = "user_01WxYzAbCdEfGhJkMnPqRsTu"
members = client.organization.workspaces.members

members.add(WS, user_id=USER, workspace_role="workspace_developer")
members.update(WS, user_id=USER, workspace_role="workspace_admin")  # comment 1
first_ten = [m.user_id for m in members.list(WS, limit=10)]         # comment 2
```

**Comment 1: argument order.** The `add` line is right, since `add` and `list` both expect the workspace ID in first position. That pattern was copied to `update`, where it doesn't apply. For `update` and `remove`, the user ID is the positional argument and the workspace arrives through the `workspace_id` keyword:

```python
members.update(USER, workspace_id=WS, workspace_role="workspace_admin")
members.remove(USER, workspace_id=WS)
```

**Comment 2: what `limit` means.** The name `first_ten` assumes that `limit=10` caps the result. It only sets how many members come back per page. The Python SDK requests further pages on its own while the loop runs, so this list collects every member of the workspace. Rename the variable, or stop the loop yourself after ten items. The list methods for organization users, invites and API keys page the same way, so check the other helpers for this assumption.

A version that reports the whole workspace, using the `user_id` and `workspace_role` that each member object carries:

```python
for member in members.list(WS, limit=10):
    print(f"{member.user_id}: {member.workspace_role}")
```